**What must happen before `helm upgrade` in an environment switch?**

Running the sandbox chart upgrade straight away is the wrong order when switching a self-hosted Claude Managed Agents environment on GKE to Agent Sandbox `v1beta1`. Change into the top directory of the archive for your server's release, and clear out the environment's warm pools before touching Helm. The example assumes namespace `cma`, release `cma` and one values file, so adapt those, plus any `--set` options, per environment. The sequence is the warm-pool delete followed by the upgrade:

```bash
kubectl -n cma delete sandboxwarmpools --all
helm upgrade cma kubernetes/chart --namespace cma -f cma-values.yaml --wait
```